**Q: So my hobby forum's real problem isn't abuse, it's people posting random unrelated stuff and ads. And honestly we don't mind a bit of swearing. Can Claude moderate for that sort of thing?**

It can, and the Claude Cookbook recipe "Building a moderation filter with Claude" (published March 3, 2024) demonstrates it in Python with `claude-haiku-5-5` for a rollercoaster enthusiast forum. These guidelines go into the prompt:

```python
rollercoaster_guidelines = """BLOCK CATEGORY:
- Content that is not related to rollercoasters, theme parks, or the amusement industry
- Explicit violence, hate speech, or illegal activities
- Spam, advertisements, or self-promotion
ALLOW CATEGORY:
- Discussions about rollercoaster designs, ride experiences, and park reviews
- Sharing news, rumors, or updates about new rollercoaster projects
- Respectful debates about the best rollercoasters, parks, or ride manufacturers
- Some mild profanity or crude language, as long as it is not directed at individuals
"""
```

The first BLOCK line keeps posts on topic and the third handles ads. Swearing is permitted under conditions: it must be mild and not directed at individuals. Substitute your own hobby's subjects to adapt it.